**Configuration review: a read-only `/Users` root in Claude Desktop on 3P**

Proposed value for `allowedWorkspaceFolders`, the managed setting that limits which folders users of Claude Desktop on third-party (3P) can attach to a session:

```json
[{"path": "/Users", "mode": "ro"}]
```

**Comment 1: the root is too wide.** `/Users` contains the home folder, which holds credentials and shell startup files. Claude can read every listed folder whatever `mode` says, so `ro` doesn't hide those files.

**Comment 2: attachment isn't the only route.** In a task in the Claude tab, Claude can read listed folders even when the user never attached them. In Auto mode it can change files there too, unless the entry's `mode` is `ro`.

**Comment 3: `ro` covers less than it appears to.** In a Claude tab task, the agent can view and search a read-only folder but can't modify it. In Code sessions other than SSH remote sessions, read-only applies to Claude's file tools only and isn't enforced for shell commands. A home folder marked `ro` is thus safe from changes in Claude tab tasks but not in Code sessions.

**Comment 4: switching to `rw` would be worse.** Inside an attached read/write folder, the agent reads and writes whatever the user's OS account can reach. The Claude tab blocks protected locations such as `~/.ssh`, but some files that hold credentials fall outside that set.

**Requested change:** list the folder that users work in.

```json
["~/Documents/Claude"]
```

No version of this list limits local MCP servers, because they run as the user.